**Q: If I turn on code execution next to web search in the Claude API, am I paying for the sandbox on top?**

No. Since February 17, 2026, code execution on the Claude API has been free when you use it with the web search tool or the web fetch tool. Either one of those two tools meets the condition. Code execution runs code in a sandbox, and it improves model capability and token efficiency.

The word "free" covers the code execution part in that pairing. If you use code execution standalone, with neither web search nor web fetch, it has its own pricing. Check those rates before you budget a workload that only runs code.